**Q: Before I write an allowlist, can I find out which MCP servers our engineers really use in Claude Code?**

Yes, through telemetry. Configure OpenTelemetry export for Claude Code, which lets it record the MCP servers and tools that users invoke, and set this variable:

```
OTEL_LOG_TOOL_DETAILS=1
```

That setting adds MCP server names and tool names to tool events, and also to the cost and token counters. Aggregate the data in your OpenTelemetry collector to see which servers people actually connect to. Both pieces are needed: the export sends the data to your collector, and `OTEL_LOG_TOOL_DETAILS=1` puts the server and tool names in it.